**I send my message to a Claude Managed Agents session, then subscribe to events, and the start of the run seems to be missing. Doesn't the stream replay from the beginning?**

It doesn't. A session's event stream delivers only events that occur after the stream opens, so anything that happens between your send and your subscribe never shows up on it. Reverse the order. This is called the stream-first pattern: open the stream, then send the `user.message` while the stream is live. In the TypeScript SDK, using the `beta` namespace:

```typescript
const stream = await client.beta.sessions.events.stream(session.id);

await client.beta.sessions.events.send(session.id, {
  events: [{ type: "user.message", content: [{ type: "text", text: "Review the auth module" }] }],
});

for await (const event of stream) {
  console.log(event.type);
}
```

With this order, the stream is already open when the agent begins working on your message.